**Q: My shell config defines some aliases only when I'm inside a certain project folder. In a sandboxed Claude Code session on my Mac they've vanished. Where did they go?**

They stopped loading because of Claude Code 2.1.349 (December 16, 2026). That release changed sandboxed sessions on macOS and Linux to run shell startup files in an empty folder. Since the files no longer ran in your project's folder, project-only aliases and functions didn't load. In Claude Desktop, the change extended to variables, which didn't load either. For those variables, the fix is to set `env` in your Claude Code settings. The change applied to sandboxed sessions on those two platforms.